**`data` and `next_page` in a Bundle targets response**

`data` and `next_page` are the top-level fields of the paginated list that the Claude Tag API (beta, Claude Enterprise only) returns for a Bundle's targets, its attachments to Slack channels and workspaces. Every item has `type`, a `btgt_` `id` and `created_at`, plus `slack_channel_id` or `slack_workspace_id`.

```json
{
  "data": [
    {
      "type": "slack_channel",
      "id": "btgt_011CZkZpBv9yQd6wKhAr8MnU1CZkZwPd5fSj8tMxUr3ZcH",
      "slack_channel_id": "slch_011CZkZmRt4vNq8sHbYw2KdX",
      "created_at": "2026-10-19T16:21:44Z"
    }
  ],
  "next_page": null
}
```